**`duration_ms`, `ttft_ms`, and `first_content_ms`**

These three attributes time an API request on Claude Code's `claude_code.llm_request` span (beta tracing), all in milliseconds. `duration_ms` is wall-clock time and includes retries. `ttft_ms` runs from request start until the first event of the API's response stream arrives, and that event comes before the first token. `first_content_ms` runs from request start to the first content block of the successful attempt. It needs Claude Code v2.1.268 or later and is absent on requests that fell back to the non-streaming path.